Path announcement is how same-named skills stay distinct in Claude Managed Agents (beta). An agent can have attached skills (entries in its `skills` array) and repository skills (found in `.claude/skills` of a mounted GitHub repository, cloud sandboxes only) at the same time. When a repository skill shares its name with an attached skill, or with a skill from another mounted repository, both remain available and each is announced with its own path.